**An annotated commit log: four changes to a Claude API client in 2024**

The commits below come from an imagined recipe assistant built on the Claude API. Each one follows a dated Claude Platform release.

*Commit 1, "Drop beta header from tool calls."* Tool use exited beta on May 30, 2024, on the Claude API, Amazon Bedrock and Vertex AI. A beta header opts a request into a beta feature, and tool use no longer required one, so the author deleted it.

*Commit 2, "Allow longer meal plans."* On July 15, 2024, Anthropic introduced a beta header that let Claude Sonnet 3.5 write outputs of up to 8,192 tokens. The commit added it to requests for that model:

```
anthropic-beta: max-tokens-3-5-sonnet-2024-07-15
```

*Commit 3, "Remove long-output header."* The line from commit 2 lasted five weeks. Outputs of 8,192 tokens on Claude Sonnet 3.5 came out of beta on August 19, 2024, and the `max-tokens-3-5-sonnet-2024-07-15` header stopped being required. The meal plans kept their longer ceiling after the deletion.

*Commit 4, "Run the SDK in the web page."* Anthropic added support for using the SDK in browsers on August 22, 2024, by returning CORS (cross-origin resource sharing) headers in API responses. The developer enabled the feature with one option in the SDK instantiation, the code that creates the client:

```
dangerouslyAllowBrowser: true
```

The four commits touch two different places. Commits 1 to 3 added or removed headers that the application sent with its requests. Commit 4 set an SDK option, while the CORS headers behind it traveled the other way, from the Claude API back to the browser.